**Q: We're moving our Java app to call Claude through a cloud provider. I assumed I'd swap out `anthropic-java` for a provider-specific library. Is that right?**

Not quite: you keep `anthropic-java` and add the platform's artifact alongside it, pinned to the same version. The Anthropic Java SDK offers these platform artifacts:

- `anthropic-java-vertex`
- `anthropic-java-bedrock`
- `anthropic-java-foundry`
- `anthropic-java-aws`, for Claude Platform on AWS
- `anthropic-java-google-cloud` (beta), for Claude Models on Google Cloud (Anthropic managed)

A Gradle build for Bedrock, for instance, declares both:

```groovy
implementation("com.anthropic:anthropic-java:3.24.0")
implementation("com.anthropic:anthropic-java-bedrock:3.24.0")
```

When you change the version of one, change the other to match.